Each barcode scanned at a grocery chain triggers a very short Claude API call that tidies the product name. The Build-tier integration runs on Claude Haiku 4.5 and fails at about 5,000 scans a minute, while token usage remains tiny.

The ceiling here is requests per minute (RPM), and its standard value depends on the model group and usage tier:

| Models | Start | Build | Scale |
| --- | --- | --- | --- |
| Claude Fable 5.2, Fable 5.1/5, Opus 5.6/5.5, Sonnet 5.6/5.5, Haiku 5.5 | 4,000 | 10,000 | 13,000 |
| Claude Opus 5, Opus 4.x, Sonnet 5, Sonnet 4.6, Haiku 4.5 | 1,000 | 5,000 | 10,000 |

Claude Haiku 4.5 stops at 5,000 RPM on Build, whereas Claude Haiku 5.5 allows 10,000 RPM on the same tier. Moving over doubles the request ceiling, but the traffic should shift gradually, since each model has its own ramp limit on usage growth.